**Effort `low` versus a time-aware prompt: which cuts more on Claude Opus 5.5?**

Dropping effort cuts more time and cost, and more score too. Anthropic compared a single Claude Opus 5.5 agent at `low` with the same agent at `medium`, its default, on three sets:

| Set | Score at `low` | Time, typical task |
| --- | --- | --- |
| DRACO (deep research) | 13.3 points lower | 84% less |
| HLE (Humanity's Last Exam) | 3.4 points lower | 30% less |
| Physics set (research-level problems) | 14.0 points lower | 47% less |

The alternative kept `medium` and added a sentence saying time matters plus an elapsed-time clock such as `[elapsed 252s]`. It saved less than `low` did and lost less score. A typical-task figure is the median, over tasks, of each task's ratio between configurations.